**Q: My interactive command just carries on even when the user's answers come back blank. What should it do instead?**

It should check the answers before using them. The plugin-dev plugin's command-development skill, in its interactive-commands reference, advises that a Claude Code slash command verify the responses after calling AskUserQuestion, the tool that collects the user's choices. When the answers are empty or invalid, the command says that something went wrong, invites the user to try again or provide configuration manually, shows an alternative approach and exits. When they look correct, it processes them as expected. The suggested instructions read:

```markdown
After calling AskUserQuestion, verify answers received:

If answers are empty or invalid:
  Something went wrong gathering responses.

  Please try again or provide configuration manually:
  [Show alternative approach]

  Exit.

If answers look correct:
  Process as expected
```